**What's a clean way to exit my event-stream loop once an Outcome is finished? Python SDK, Claude Managed Agents.**

Put the terminal verdicts in a set and test each grading result against it. With Outcomes, a Managed Agents beta feature where a grader agent checks the writer agent's artifact against a rubric, every grading pass ends with a `span.outcome_evaluation_end` event. Save its `result`, and break when it is terminal:

```python
BETAS = ["managed-agents-2026-04-01"]
TERMINAL = {"satisfied", "max_iterations_reached", "failed", "interrupted"}
res = None

with client.beta.sessions.events.stream(session.id, betas=BETAS) as stream:
    for ev in stream:
        if ev.type == "span.outcome_evaluation_end":
            res = ev.result
            if res in TERMINAL:
                break

print(res)
```

`needs_revision` is not in the set, so the loop keeps reading while the writer revises. Afterward, `res` shows which of the four endings occurred. `client` is `anthropic.Anthropic()`, and `session` is your existing session.